**Why a valid project ID alone can fail**

Leaving out the organization makes the Claude Compliance API remote session list span every organization that the key can read. A project-filtered request allows exactly one, so a Claude Enterprise key with access to several gets a 400. Name the project's own `organization_uuid`, and no other, in `organization_ids[]` next to `project_ids[]`, which takes IDs from the new projects experience. In cURL:

```bash
curl --fail-with-body -sS -G \
  "https://api.anthropic.com/v1/compliance/apps/sessions/remote" \
  -H "x-api-key: $ANTHROPIC_COMPLIANCE_ACCESS_KEY" \
  -H "anthropic-version: 2026-10-21" \
  --data-urlencode "organization_ids[]=91012d09-e48b-438e-a489-1bebfd8fa6f9" \
  --data-urlencode "project_ids[]=chan_01Hq7ZkXw3Tn5vB8mRc2LdPy"
```